Catalog numbers in a stamp dealer's inventory program are small, and the developer is adding a close-up view for an agent on `claude-opus-5-6`. The draft code remembers the last close-up area and offsets later clicks against it. It also rejects scrolls that carry no position.

Neither rule fits the computer toolset, which is in beta in the Python and TypeScript SDKs. Its `zoom` tool takes a `region` whose corners are pixel positions in the full screenshot. A driver that sends resized screenshots scales that `region` by the same factor it applies to `coordinate` and `start_coordinate`.

After the zoomed image goes back, the next points Claude sends still refer to the full screenshot, so the offset logic should be removed. A click or scroll with no `coordinate` is valid: it acts at the cursor and needs no conversion.